**An idle project reaches its time limit**

A conference organizer ran last year's event planning in a Claude project full of conversations and artifacts. Nobody has touched it since the event. Her employer is on the Claude Enterprise plan and limits how long data is kept, and she wonders whether the conversations would survive if the project itself expired.

They would not. The limit comes from custom data retention controls, the Enterprise plan feature that a Primary Owner or Owner uses to manage storage time for chats and projects. When projects reach the end of their retention period, they are deleted together with any chats and artifacts inside them. The deletion is permanent and cannot be reversed.

A project's period starts from its last update, which includes creating a chat in it or modifying the project knowledge base.